CCPA / CPRA stands for the California Consumer Privacy Act and the California Privacy Rights Act. The `compliance-check` skill in Anthropic's Legal Productivity Plugin describes their scope as businesses that collect personal information of California residents and that also meet revenue, data volume or data sale thresholds. The skill cautions that regulatory requirements change frequently and should be verified with authoritative sources.